**`id` and `expires_at` on a Skills response**

`id` and `expires_at` are two fields of the `container` object that the Claude Messages API returns when a request uses Agent Skills. Skills run in the code execution environment, and `id` identifies the container used for that run. `expires_at` is the container's expiration timestamp. In the Anthropic Python SDK, the identifier is read as `response.container.id`, and sending it in a later request's `container` parameter reuses the same container.